# Briefing: Parallel Search in Questions and Answers

**What is Parallel Search?**
It is a plugin offered in the Claude marketplace for searching the web, carrying out web research and scraping public pages. Its listing has an "Add to Claude" option.

**What kinds of requests does the listing suggest?**
Three sample prompts appear on the page. One asks for the original study behind the claim that forming a habit takes 66 days, and for what the researchers actually measured. Another compares the free plans of Notion and Asana, asks how many guests each allows, and requests citations to both pricing pages. The last asks for the latest stable Python release, with the release date quoted and a link to the official announcement.

**Is a Parallel account necessary?**
That depends on the feature. Without an account, a user can run Search, Fetch, Decisions and fast image search, subject to usage limits. Sign-in is required for Research, for advanced image search and for monitoring, the feature that tracks changes on the web over time.

**How are signed-in calls charged?**
After any included usage, they are billed at Parallel's API rates. For monitoring, the listing adds that each scheduled run is billed.

**Does everyone get the same tools?**
Not necessarily, since the listing says tool availability varies by account and client.